# The hiring-review skill: what it is for

Anthropic's claude-for-legal repository on GitHub contains an employment-legal plugin, and one of its skills is hiring-review. A skill here is a file of written instructions that Claude follows for a particular kind of task. This one reviews an offer letter together with any restrictive covenants (clauses such as non-competes and non-solicits) and includes a check of the jurisdiction that applies. It is invoked as `/hiring-review`, with either an offer letter file or a description of the hire. It is also meant for moments when a user attaches an offer or says "review this offer", "can we use a non-compete here", "check this offer letter" or "hiring in [state]".

The skill's own view is that offer letters are "mostly boilerplate until they're not", and it places its value in two checks: jurisdiction and restrictive covenants. It does not state the law and does not store it. Covenant enforceability, pay transparency, salary-history limits and exemption criteria are researched for each hire and cited when the review is done.

Information about the company comes from a configuration file that Claude is told to load:

```
~/.claude/plugins/config/claude-for-legal/employment-legal/CLAUDE.md
```

That file supplies the jurisdictional footprint, the hiring review triggers, the restrictive covenant policy and the location of the offer letter template. Its `## Outputs` section holds the work-product header that Claude is told to put at the top of the review, and the header varies with the user's role.

With that context loaded, the skill directs Claude to examine four subjects: jurisdiction, classification, restrictive covenants and background check compliance. Anything that matches an entry in the jurisdiction-specific escalation table is to be flagged.